Picture an agent built on Claude that calls an MCP connector tool, a server tool, a client tool through the tool runner, and a tool in a self-hosted sandbox. Which OpenTelemetry setup captures each one? The first two are executed by the API, so they belong to API tracing. The last two are picked up by the Anthropic SDK, through SDK tracing. An agent that uses the full mix is traced completely only when both kinds of tracing are on.